Lars is sketching the settings for a new helper in anthropic-sdk-typescript, meaning hand-written public code built on the generated client. His draft has two switches that make no sense when both are on, a convenience function that repeats an existing one, and a placeholder name he plans to improve later.

The option design rules in the repository's CLAUDE.md touch all three. There is one way to do each thing, so he drops the function that does what an existing one already does. An option name can't change after release, so the placeholder has to be settled and reviewed before the helper ships. And when two settings can contradict each other, the rule is to look for one setting with more values that removes that state. Lars replaces his two switches with a single option whose values cover only the meaningful combinations.